An advice message in a Claude Managed Agents (beta) session may reach the client with no text at all, only `[{"type": "redacted"}]`. The agent has lost nothing in that case, since it reads the full advice on the server. Switching to another client surface will not reveal the text, because all of them show the same content. The client also cannot include such a block in its own events without getting a 400. This happens when the advisor, the model the primary thread consults mid-turn, is a redacted advisor such as `claude-opus-5-6`.